**Deciding what to write when a prospect offers no hook**

The outreach-composer skill belongs to Anthropic's Small Business plugin, in the knowledge-work-plugins repository on GitHub. One of its reference files, the Slop Test, lists the patterns that make copy read as machine-written, and every draft is to be run through it before the business owner sees it. The test asks that a message open with the specific reason for writing, such as a permit filing or a mutual customer. That reason is the hook, and its presence or absence decides what kind of message Claude should write.

*If there is a real hook,* the message opens with it. The file's example is "Saw you filed for the Kellogg Street building. Congratulations."

*If there is genuinely none,* meaning no signal, no connection and nothing specific, Claude is told not to manufacture one. It is to do two things instead: write a shorter, honestly cold message, and tell the owner that the message is cold. The Slop Test supplies sample wording for that note to the owner:

```
No specific trigger on this one, so it's a straight cold intro. Shorter on
purpose — there's nothing to reference and pretending otherwise is worse.
```

Two reasons are given for taking the cold route. The first concerns results: the Slop Test holds that an honest cold email at 40 words outperforms a fake-warm one at 120. The second concerns reputation: the honest version does not cost the owner credibility if the prospect ever compares notes.